On Friday afternoon, a help desk lead plans an email asking two hundred colleagues to quit and reopen Claude, because she has just pushed a change that switches off product analytics. Many of them leave the app open for days.

The email isn't needed for the change to take hold if the devices run Claude Desktop 20.24353.0 or later on third-party (3P). When she sets `disableNonessentialTelemetry` (product analytics) or `disableEssentialTelemetry` (crash, error, and performance reports) to `true`, an open app stops sending that category shortly after its next configuration check, without waiting for a restart. `disableNonessentialTelemetry` also reaches the Claude Code sessions that are already running on the device.

Her team may still get questions, since the app continues to ask the user to restart. She should confirm the installed version first, as this behavior applies only from 20.24353.0 onward.